**HTTP 400, 429 and 503 on EFS list and marking requests**

Status codes 400, 429 and 503 can come back from two requests made by a platform that offers Enterprise Frontier Safeguards (EFS) to its customers: the request for the eligibility list and the request that marks a customer as eligible. For any of the three codes, follow the documented procedure for downloading the list with the API or for marking each eligible end customer. A 404 error while downloading the list's file is handled the same way.